An engineer at a property management company built one catch-all function for an AI model. It takes a free-text string and then guesses whether to send an email or book a calendar slot, and hand-written checks for bad input keep piling up.

Model Context Protocol (MCP) tools are shaped differently. A tool is a schema-defined interface that a model can call, and each one performs a single operation with typed, clearly defined inputs and outputs. MCP uses JSON Schema for validation.

He would split the function into separate tools, one for email and one for calendar events, each with its own schema. This excerpt from a flight search tool shows the form, with typed properties and a list of required ones:

```json
"inputSchema": {
  "type": "object",
  "properties": {
    "origin": { "type": "string", "description": "Departure city" },
    "destination": { "type": "string", "description": "Arrival city" },
    "date": { "type": "string", "format": "date", "description": "Travel date" }
  },
  "required": ["origin", "destination", "date"]
}
```